Nothing Helen has found suits the way her accounting practice handles its month-end routine, so she has decided to build her own Claude plugin from the ground up. She has never made one and wants to be walked through it.

The Plugin Management plugin in the Claude marketplace includes a skill for this, named `create-cowork-plugin`. According to the listing, it guides users through creating a new plugin from scratch in a cowork session, and it is meant for when users want to create, build, make, develop or scaffold a plugin. Helen's goal matches that description directly, because she is starting with nothing rather than adapting an existing plugin; adapting one is the job of the plugin's other skill, `cowork-plugin-customizer`. She can add Plugin Management from claude.com/marketplace/plugins/cowork-plugin-management and then ask to build a plugin in a cowork session.